**`CLAUDE_AGENT_SDK_MCP_NO_PREFIX`**

`CLAUDE_AGENT_SDK_MCP_NO_PREFIX` is a Claude Code environment variable that changes how tools from SDK-created MCP servers are named. Such tools normally carry an `mcp__<server>__` prefix, where `<server>` is the server's name. With the variable set to `1`, Claude Code skips that prefix and each tool keeps its original name. The variable is for SDK usage only.

```bash
export CLAUDE_AGENT_SDK_MCP_NO_PREFIX="1"
```